A bot that joins a Zoom meeting with an OBF ("on behalf of") token cannot get in unless the owner is present. The remedy is to keep trying at an interval that the developer can configure, waiting for the owner to arrive, while a circuit breaker stops the process once a fixed number of attempts is used up. The Meeting SDK Bot (Linux) guide in the Zoom plugin for Claude labels this stage "Join with Retry".